**The tool runner and its compaction method**

The tool runner is a helper in the Anthropic SDKs that operates the tool-use loop: when Claude calls one of the developer's tools, the runner executes it and sends the result back. It also has a method known as the tool runner compaction helper. That method sends a request for on-demand compaction, the Messages API feature that replaces earlier messages with a summary written by Claude. The request goes out once the current turn and its tool calls finish.